Marisol runs a small candle shop and asks Claude for a three-part promo video. She worries that she will get three clips of random gestures that never add up to a story.

The QuickDesign skill, in the anthropics/claude-plugins-community repository, addresses this in its narrative-arc reference. It tells Claude to put the storyline first: before drafting any prompts for a multi-segment video, Claude writes a one-line beat for each segment. A beat is the story step that a segment carries in the open, reveal, close arc. The reference's own example reads:

```
Seg 1: pointing at the panda. Seg 2: hand drops, turns to camera. Seg 3: smiles, slight wave.
```

The reason given is that three independent micro-actions leave Seedance, the video model, with no through-line. Once Marisol's three lines exist, each prompt can be written to advance them.